When a primary owner uses the self-serve flow to accept the Business Associate Agreement and turn on the HIPAA configuration for an organization, the Compliance API writes an activity for it. That activity can be retrieved by filtering the feed by type with the `activity_types[]` query parameter:

```
GET /v1/compliance/activities?activity_types[]=org_hipaa_self_serve_enabled
```

The type that describes this self-serve enablement is `org_hipaa_self_serve_enabled`.